**Comparison: config-guide and debug-plugins in claude-tag-troubleshoot**

The claude-tag-troubleshoot plugin in the GitHub repository anthropics/claude-tag-plugins includes two skills for @Claude, the agent that replies when tagged in a connected chat surface. One explains configuration, and the other diagnoses a running session.

| | `config-guide` | `debug-plugins` |
|---|---|---|
| Kind | Reference guide for configuring @Claude agents | Step-by-step in-container diagnostic |
| Deals with | Agents, agent scopes, identity profiles, presets, connections, rules, GitHub repositories, custom instructions, the inheritance model and best practices | Mount directories, the launch command and startup logs |

**What config-guide provides.** The guide states that it is currently written for the Slack surface, and its frontmatter (the metadata at the head of its `SKILL.md` file) contains the line `allowed-tools: Read`. Its content is divided among reference files by topic. Someone asking about agents, agent scopes, the resolution chain or per-field inheritance is served by `agents-and-scopes.md`. Identity profiles, scopes, rules, credentials and repo permissions are treated separately in `identity-profiles.md`.

**What debug-plugins provides.** The plugin's README says this skill determines which configured plugins and skills loaded, which failed, and why.

**How one leads to the other.** The handoff is written into `config-guide`. After Claude has explained configuration, it can suggest that the user run `debug-plugins` to verify that the change actually took effect inside the container. The guide specifies, with emphasis, that this run belongs in a **new** Slack thread.